A memory error during scvi-tools work is caused by too many genes, according to the data preparation reference in the scvi-tools skill of Anthropic's Bio-Research plugin. The listed solution is to subset to highly variable genes (HVGs) first. Once the AnnData object `adata` carries a `highly_variable` mask in its gene metadata, the subsetting looks like this:

```python
# Subset to highly variable genes
adata = adata[:, adata.var['highly_variable']].copy()
```